Searching a repository for an API version string turns up nothing, which puzzles the maintainer of a subtitle-editing tool whose agent commands clearly work. He suspects that a forgotten wrapper script is setting it.

No wrapper is required. The `ant` CLI sends the version header without its being typed on the command line. In Anthropic's example, the command contains no version at all:

```bash
ant --debug beta:agents list
```

Yet the request in the resulting trace includes this header:

```text
Anthropic-Version: 2026-10-21
```

`--debug` prints the exact HTTP request and response to stderr with API keys redacted, so running it locally shows what his own commands carry. The version header is separate from `Anthropic-Beta: managed-agents-2026-04-01`, the line just above it, which appears because agents are a beta resource.